**Decision guide: what a partial file is worth in a math-proof siege run**

Workers in `/math-proof:siege` (the multi-round skill of the math-proof plugin) do not always finish. The plan brief tells the judge, the sub-agent that directs each round, how to treat unfinished work.

*Is the query really partial?* Look at its line in `DIR/index.md`, where DIR is the run directory. The line reads "query | status | abstract" and is sometimes followed by "| re-run: status | abstract". If there was a re-run, its status overrides the first. A query left at "partial" has a file `DIR/round{r-1}_q{k}.partial.md` containing the notes of an engine that was cut off part-way.

*Does it survive screening?* Apply the test used for finished files, and write either `round{r-1}_q{k}: OK` or `round{r-1}_q{k}: DEGENERATE: one-line reason` as that query's line in `DIR/judge/screen_r{r-1}.md`. Incompleteness alone is no ground for DEGENERATE. A query with status no answer, by contrast, is marked `DEGENERATE: no answer`.

*Does it lack a complete proof or refutation of the goal?* Then read it for leads and for material to build new queries on. Nothing in it is established. It can prompt a query or an OPEN line in the claims ledger, but never by itself a PROVED line.

*Does it hold a complete written proof or refutation of the [GOAL] claim?* This is the one exception, and it extends to an earlier goal, since raised, that the brief's audit rule still covers. The proof counts as "in hand" exactly as if the file were finished. The judge writes the settled [GOAL] line, the ledger line tagged as the headline goal, with that query's stem (for example `round3_q2`) as its locator. The verify queries then decide.